**Agent definition with `pptx` and `docx` skills gets refused on our own server**

*I thought the prebuilt skills shipped with every Claude Managed Agents install. Our report agent names both, and the self-hosted server won't accept it.*

The prebuilt skills are among the hosted features that a self-hosted Claude Managed Agents server doesn't have. It refuses an agent that names any of the four: `docx`, `pdf`, `pptx`, or `xlsx`.

You can bring them in yourself. Get each skill's source from https://github.com/anthropics/skills and upload it to your server as a custom skill. For your report agent, that means uploading the `pptx` and `docx` skills and having the agent use those custom skills in place of the prebuilt ones.